Prototype keys from a hackathon are still calling Claude's Messages API through AWS at a solar panel installer, and some of them have no expiration date. The IT lead wants those calls refused without a blanket ban on token authentication.

The keys are long-term bearer tokens (Amazon Bedrock API keys), and Claude in Amazon Bedrock serves the Messages API on the `bedrock-mantle` endpoint. An IAM Deny statement for that endpoint has these parts:

| Part | Value |
| --- | --- |
| Denied action | `bedrock-mantle:CallWithBearerToken` |
| `Resource` | `*` |
| Operator | `StringEquals` |
| Condition key | `bedrock-mantle:bearerTokenType` |
| Required value | `LONG_TERM` |

The condition confines the denial to tokens of the long-term type. Since a token works on `bedrock-runtime` too, the policy needs a second Deny statement for that endpoint. The policy blocks use of the tokens, not their generation.